A teaching assistant named Omar expected to subclass something or register a plugin before his new grading helper would show up in Anthropic's Agent SDK workshop (anthropics/agent-sdk-workshop). He went looking for a registration function.

The structure is simpler than that. The workshop's shared library of sub-agents, the specialists a main agent can delegate to, is one Python dictionary. Each key is a sub-agent's name and each value is an `AgentDefinition`, the object holding that sub-agent's settings:

```python
SUBAGENT_CATALOG: dict[str, AgentDefinition] = {
    ...
}
```

To create his helper, Omar adds one more entry to `SUBAGENT_CATALOG`, with a name such as `"grader"` as the key and an `AgentDefinition` as the value.